**What privacy protections are built into Claude smart reports, and can an admin switch them off?**

Smart reports, the Claude Enterprise feature that analyzes how a team uses Claude, have two guardrails for restricted topics such as health, union activity, and personal life. The first blocks custom questions on those topics. The second limits sessions that Claude identifies as involving a restricted topic to aggregate analysis, so the report shows no session summary for them.

Both guardrails are always on, and you can't turn either one off. That makes them different from the feature as a whole, which is off by default and has to be turned on in your organization's settings. Smart reports also aren't designed for evaluating individual performance or making employment decisions, and they should not be used that way.